**Blocked from Claude and think it's an error?**

The person to contact is your IT administrator. That applies if you belong to a Claude Enterprise organization, are denied access to Claude because of the IP address you're connecting from, and believe the denial is wrong. Such denials come from IP allowlisting, a feature found only on Enterprise plans that rejects requests from addresses your organization hasn't approved.